# Design note: what depends on the Enterprise Admin Console in Claude Desktop on 3P

**Context.** Claude Desktop on third-party (3P) is Claude Desktop deployed so that all model inference passes through a provider the organization configures. It has no seat licensing. The cloud provider bills token-based consumption. Administration happens in the web-based admin console, and MDM (mobile device management) or a bootstrap server are further ways to configure it. The channel affects three areas.

**Access management.** Administrators using the Enterprise Admin Console work in **Organization settings** on claude.ai. There they add users and groups, connect SCIM and single sign-on, hand out administrator roles and define per-group permission policies. A deployment configured by MDM or by a bootstrap server handles access in those channels.

**Browser features.** Four web features exist on 3P: the built-in browser, web search, Research and Claude in Chrome. Of these, Claude in Chrome works only when the organization is managed from the Enterprise Admin Console. The condition on web search concerns the inference path: Amazon Bedrock deployments, and gateways that do not forward Anthropic server tools, need a web search provider configured beforehand.

**Monitoring.** Many Compliance API and Analytics API capabilities can be achieved by OpenTelemetry export to a collector the organization runs. Management from the Enterprise Admin Console adds the option of turning on the Compliance API, whose Activity Feed shows administrator activity.

**Consequence.** An organization that wants Claude in Chrome has to be managed from the Enterprise Admin Console, and that choice also determines where its users, groups and roles are maintained.